Among the emails a subpoena would sweep in, a manufacturer's junior counsel spots threads with the legal department and fears that producing them would waive protection.

The subpoena-triage skill in Anthropic's claude-for-legal litigation-legal plugin expects this. It notes that attorney-client privilege or work product is almost always implicated for anything legal-related, and often for communications involving in-house or outside counsel. It also has Claude check other privileges: trade secret, HIPAA if applicable, state privilege and common interest.

A privilege log will be required, and Claude flags its format as set in the plugin's configuration:

```
~/.claude/plugins/config/claude-for-legal/litigation-legal/CLAUDE.md
```

The triage treats privilege scoping as a first-pass read, marks those findings `[SME VERIFY]`, and leaves the final call to counsel.